A property manager messages the developer: "Just asked Claude for the lease list through the new connector." The developer needs to see that call arrive on their own side, and quickly.

In a Claude Enterprise MCP tunnel, the proxy routes requests to the MCP server and logs `request completed` with the server's status. Search for it within 2 minutes of the test call.

On Helm:

```bash
kubectl -n mcp-tunnel logs -l app.kubernetes.io/component=gateway \
  -c mcp-proxy --prefix --tail=-1 --since=2m | grep "request completed"
```

On Docker Compose, in the install's deployment directory:

```bash
docker compose logs --since 2m mcp-proxy | grep "request completed"
```

An install with another name uses it in place of `mcp-tunnel`. The line to read has the connector's hostname in `request_host`. For a research preview tunnel, both commands apply only on release 3.0.0 or later.